The 1-hour cache lifetime is an optional setting of prompt caching in the Claude API. It extends how long cached content lives, from the default of 5 minutes to 1 hour. The trade-off is price: writing to the cache, which is what the initial request does when it stores Claude's preprocessing work, costs more with the 1-hour lifetime than with the default.